After lunch, Lena returns to a Claude Code session she left open on a mobile app project. She has switched models a few times this week and keeps a sticky note on her monitor to track which one she is using, but the note is clearly out of date.

Claude Code can answer the question itself. Running the `/status` command shows the current model, and it can be run at any time:

```
/status
```

This makes it a handy check after any of the three ways of choosing a model in Claude Code: the `/model` command, the `--model` launch flag, or the `ANTHROPIC_MODEL` environment variable. If `/status` reports a model Lena didn't intend, she can type `/model`, pick another from the interactive menu, and the change applies immediately.